A data analyst at a software consultancy wants to measure how long staff wait for an answer after asking for a higher spending cap. His first script crashed on requests that nobody had decided yet. The Claude API's `SpendLimitIncreaseRequest` object, which the Deny Spend Limit Increase Request endpoint returns, has the fields he needs. `created_at` is a date-time string, such as `"2019-12-27T18:11:19.117Z"`, and `resolved_at` is either a date-time string or `null`. Subtracting the first from the second gives the wait, provided he skips rows where `resolved_at` is `null`. The `resolution` field describes how the request was resolved, for example `{"type": "decision"}`, and it stays `null` while the request is pending, so his script can filter out undecided requests by checking it.